One nonprofit, two installations: its grant-search agent runs on Kubernetes with a sandbox image built in-house, and its volunteer-matching agent runs on Docker Compose with agent identity in use. The sole engineer asks whether the standard update steps cover both.

Neither is fully covered. An upgrade of self-hosted Claude Managed Agents to 0.20.0 has additional "Customized deployments" steps, and the triggers depend on the platform:

- **Kubernetes:** the egress gateway, a sandbox image of your own, the Files API, or a separate database role for migrations.
- **Docker Compose:** agent identity, or a separate database role for migrations.

The in-house image triggers the extra steps for the first installation, and agent identity triggers them for the second. A separate database role for migrations is the one item that applies on both platforms.